To let a new person reach a Claude Code session through a Telegram bot, the owner needs the 6-character code that the bot sent back when that person first DMed it; the first message itself was dropped. Entering `/telegram:access pair <code>` in the assistant session puts the person in `allowFrom`, the allowlist, and triggers a confirmation on Telegram. To turn the request down quietly, `/telegram:access deny <code>` throws the pending code away without telling the sender. The Telegram plugin for Claude Code calls this default flow pairing.